**Q: I'm reviewing Claude's Microsoft 365 connector. What certifications does Anthropic hold, and does a DPA come with every plan?**

Anthropic, which hosts Claude's Microsoft 365 connector, has SOC 2 Type II with an annual audit, and it is ISO 27001 certified. As for the DPA, it is available on Team and Enterprise plans. That is a narrower set than the connector's own availability, because the Microsoft 365 connector is offered on all Claude plans: Free, Pro, Max, Ultra, Team, and Enterprise. For comparison, a personal Microsoft account connection on Free, Pro, Max, or Ultra falls under Anthropic's Consumer Terms of Service and Privacy Policy.